To teach Claude a specific job, a team can write its method, its workflows and its connections to tools into one set of files. That set of files is called a plugin, a feature of Claude's paid plans. The person asking for one doesn't have to work out which pieces it needs. They describe the job, and Claude assembles a fitting mix of skills (knowledge and workflows), connectors (links to tools) and sub-agents (specialized helpers for complex tasks).